An engineering lead at a health software company remembers that his developers once set up several recurring coding jobs, and nobody is sure what each one still does. The company's Claude Enterprise organization now has the unified HIPAA configuration, and an Owner plans to switch cloud automation on this afternoon.

Those recurring jobs are Claude Code routines, and they don't wait for anyone to restart them. When an Owner turns on scheduled tasks under Organization settings > Capabilities > Remote sessions (shown as Routines in some organizations), existing routines start running again by themselves. The review therefore has to come before the switch. The lead should go through the routines with his team first. The Owner also waits one hour after the configuration is applied and turns on unified Claude, the combined chat and Cowork experience, before enabling scheduled tasks.